**Decision guide: speeding up a query, by warehouse**

The sql-queries skill in the Data Analyst plugin (anthropics/knowledge-work-plugins) gives separate performance advice for each system. Start from the one that runs the query.

**If it is PostgreSQL,** profile with `EXPLAIN ANALYZE`. Add indexes to columns that are often filtered or joined, and partial indexes for common filter conditions. Where a correlated subquery uses `IN`, prefer `EXISTS`. Concurrent access calls for connection pooling.

**If it is Snowflake,** large tables get clustering keys rather than traditional indexes, and filtering on those key columns enables partition pruning. Match the warehouse size to the complexity of the query. `RESULT_SCAN(LAST_QUERY_ID())` avoids re-running an expensive query, and transient tables suit staging or temporary data.

**If it is BigQuery,** watch the bytes scanned, because billing is per byte scanned. Always filter on partition columns, which are usually dates, and avoid `SELECT *`. Cluster frequently filtered columns within partitions. A dry run previews the cost before a large query executes. For large-scale cardinality estimates (approximate counts of distinct values), use `APPROX_COUNT_DISTINCT()`, and parameterize scripts with `DECLARE` and `SET`.

**If it is Amazon Redshift,** check the plan with `EXPLAIN` and look for DS_BCAST and DS_DIST, since the goal is to avoid cross-node data movement. Design distribution keys (DISTKEY) for collocated joins and put sort keys (SORTKEY) on frequently filtered columns. Run `ANALYZE` and `VACUUM` regularly, and use late-binding views for schema flexibility.